**How to install Claude for Google Workspace on your own account and open it**

Claude for Google Workspace adds a Claude sidebar to Google Docs, Sheets, and Slides. Before starting, confirm two things: you are on a Pro, Max, Ultra, Team, or Enterprise plan (the extension is in beta for these), and your Google account is permitted to install Google Workspace Marketplace apps. If an admin has already installed Claude for you, skip to the second list.

**Install**

1. Open the Claude listing in the Google Workspace Marketplace.
2. Click "Install," pick the Google account you use for Docs, Sheets, and Slides, and click "Continue."
3. Review the permissions and click "Allow."
4. Reload any Docs, Sheets, or Slides files that are already open.

You do this once. A single install serves all three apps, so there is no separate extension to find for Sheets or for Slides.

**Open the sidebar**

1. In a Docs, Sheets, or Slides file, go to Extensions > Claude > "Open Claude."
2. On first use, Google shows the permissions Claude needs. Review them and click "Allow."
3. Sign in with your Claude account in the sidebar. Enabling your connectors at this point is optional.
4. Send a first message about the file, such as "Summarize this document in five bullets."

**If the install is blocked**

A greyed-out install button, or the notice "This application is not allowed by your administrator," means you cannot finish on your own. Google issues that notice, not Claude, and it stays until a Google Workspace admin allows or installs Claude.